**Q: I'm an admin on Claude Enterprise. I'd like only our AppSec team to set up Claude Security projects, and I want our security lead to see all of them. Is that possible?**

Yes, through role-based access control (RBAC). Claude Security is in beta on Enterprise plans, and admins control it by configuring the capabilities in custom roles. You decide which roles can create projects, and which roles can view, triage, or manage all projects in the organization.

For your setup, let the AppSec team's role create projects, and give the security lead's role the ability to view all projects, or to triage or manage them if the job calls for more. Anyone on a custom role also needs both the **Claude Security** and **Claude Code** capabilities to use the product at all.